File frames are what Inference hooks (Claude Enterprise) send to your AI security server for each file covered by the beta file checks. A server written without support for them normally replies `allow`, since the protocol instructs it to allow any frame type it doesn't recognize. The result is that every file passes, and no **Failure handling** setting changes that, not even **Block the request**. Put your file frame rules into the server first, and turn on **Check files** afterward.